A hospital network's IT director is drafting next year's security budget and wants to know whether attackers using AI are a distant worry or a near one. Anthropic's cybersecurity solutions page treats the threat as near. It states that frontier AI models "have surpassed all but the most skilled humans at finding and exploiting software vulnerabilities." The claim covers two separate skills: locating a flaw in software, and turning that flaw into a working attack.

On timing, Anthropic wrote, "Within months, we expect these capabilities will proliferate across AI models and become widely accessible to everyone, including attackers." This is Anthropic's forecast rather than a completed event. For the director, it means that Anthropic does not expect the capability to stay confined to a few models, and that its stated timescale is months.